**Postmortem: the Ruby batch worker that waited forever**

*Summary.* A nightly Ruby job submitted support tickets for summarizing through Message Batches, the Claude API feature for submitting many requests together and collecting the replies later. The job's worker never reached the step that reads output.

*Intended flow.* The job followed the three stages of a batch in the Claude Ruby SDK. It submitted work with `client.messages.batches.create(requests: [...])`, checked `client.messages.batches.retrieve(batch.id).processing_status` until processing was over, and then read entries from `client.messages.batches.results_streaming(batch.id)`.

*Cause.* The second stage contained this line:

```ruby
sleep 60 until client.messages.batches.retrieve(batch.id).processing_status == "ended"
```

The Ruby SDK reports `processing_status` as a Symbol. A Symbol never equals a String, so the condition stayed false after the batch had finished, and the loop kept sleeping.

*Contributing factor.* The long wait did not look suspicious at first, because a batch can take up to 24 hours. When an engineer finally restarted the worker, `batch.id` existed only in a local variable and disappeared with the process.

*Fix.* The comparison now uses the Symbol:

```ruby
sleep 60 until client.messages.batches.retrieve(batch.id).processing_status == :ended
```

*Follow-up actions.*

- Write `batch.id` to storage as soon as `create` returns. Later calls to `retrieve`, `results_streaming` and `cancel` each need it.
- Search the worker for other String comparisons. Result types are Symbols as well, so code that inspects `result.type` must compare with `:succeeded`, `:errored`, `:canceled` or `:expired`.